Zoom's classic OAuth scope `phone:read` covers SMS and fax APIs for Zoom Phone, as listed in the Classic OAuth Scopes reference of the partner-built Zoom plugin in Anthropic's knowledge-work-plugins repository. The SMS APIs under this permission are Get user's SMS sessions, List user's SMS sessions in descending order, Get SMS session details, Get SMS by message ID, Sync SMS by session ID and List user's opt statuses of phone numbers. The fax APIs are Get extension's fax logs and Download fax file.